**`input_tokens` and `output_tokens` as a size estimate**

`input_tokens` and `output_tokens` appear in the `usage` field of a Claude API response. Added together, they give roughly the size of an agent's next request:

```
input_tokens + output_tokens ≈ size of the next request
```

The sum works because the next request repeats the last request and adds Claude's reply. It is an estimate, not an exact count. With server-side compaction (beta, header `compact-2026-09-04`), which swaps older messages for a summary, this total is checked after each response to decide when to ask for that summary.